The `tunnel-client` service in a Docker Compose install of a Claude Enterprise MCP tunnel can diagnose its own connection with the `doctor` command. Run it from the install's deployment directory:

```bash
docker compose exec tunnel-client /tunnel-client doctor --config /etc/tunnel-client/config.yaml
```

Fix the check that fails. When the container isn't running, use `docker compose logs tunnel-client` instead and look up the error it prints among the tunnel client errors.